**Our model gateway validates Microsoft Entra ID tokens against its own app registration. Config for self-hosted Claude Managed Agents?**

With `inference.provider` set to `gateway`, use the `azure` credential supplier as the `credentials` block in the server's settings file:

```yaml
inference:
  credentials:
    supplier: azure
    azure: { scope: "api://11111111-2222-3333-4444-555555555555/.default" }
```

Build `scope` from the gateway's app registration: take either its application ID URI or its application ID, and append `/.default`.

Make sure the scope names the gateway's own registration and nothing else. The server hands this token to the gateway, so a token issued for some other resource would allow whoever runs the gateway to act as your server against that resource.